A help-desk technician gets a ticket: a developer's Claude Code quits at launch while the laptop is offline, yet a session opened earlier that morning was unaffected when the connection dropped.

One setting to check is `forceRemoteSettingsRefresh`, which Claude Code's HIPAA settings example in the anthropics/claude-code repository sets. With it, Claude Code (local mode) exits at startup if it can't fetch fresh server-managed settings.

Two limits define its reach. The check runs at startup only, so it doesn't act on a session that has already begun. It also runs only in sessions that fetch server-managed settings. If this developer's sessions fetch them, the technician's task is to restore the connection needed for that fetch and have the developer start Claude Code again.